A fitness coach published a workout planner that he made as an artifact in a Claude chat. Most of his clients have no Claude account, and he's about to upgrade from Pro to Team, so he wonders whether the link will still serve them.

Anyone with the link can view and use a published chat artifact without a Claude account. Visitors are asked to sign up only for features that use Claude. Clients signed in on Free, Pro, Max, or Ultra plans can also copy and save it, and features that use Claude count toward their own usage limits.

The upgrade doesn't break anything he has already sent. If an artifact was published before upgrading to Team, its public link keeps working afterward. These rules cover legacy artifacts, which show "Publish" on Free, Pro, Max, and Ultra plans.